`bearer` and `basic` credentials get a full replacement of `auth` whenever an update includes that object. In the Claude Tag API (beta, Claude Enterprise organizations only), a `bearer` credential adds HTTP headers to Claude's request, and its secret is `headers` with every header and its value. A `basic` credential uses HTTP Basic authentication, and its secret is `username` together with `password`. The object must also carry the credential's `type`.